**Q: Which entry in the compliance feed shows someone flipped managed agents for our org?**

It's the update whose `type` is `managed_agents_enabled`. Call the Claude API's `GET /v1/compliance/activities`, find the `ClaudeOrganizationSettingsUpdated` activities, and scan each one's `updates` array for that type. The entry records a change to the organization's managed agents setting. Its `previous_value` holds the state just before the change and its `current_value` the state just after:

```json
{
  "type": "managed_agents_enabled",
  "previous_value": true,
  "current_value": false
}
```

Each of those two fields is an optional boolean or null, which means your code shouldn't assume that a `true` or `false` is always present.